Reading the right domain and ID, supplying a connect token or setup token, and finding or adding a certificate authority (CA) all happen on the correct tunnel's page when a Claude Enterprise MCP tunnel install is being fixed. That page is reached through **Organization settings > Tunnels** in claude.ai. The person who opens it and performs these tasks is an Owner, a term covering both Owner and Primary Owner. A research preview tunnel needs release 3.0.0 or later for this fix.